Aisha, a site reliability engineer, leaves Claude Code running on her laptop during a release and heads into a meeting. She has two wishes: to redirect Claude from her phone, and to have deploy failures show up in that session unprompted.

Two Claude Code features cover these, and both work with the local session. With Remote Control she drives the session herself from claude.ai or the Claude mobile app, which answers the first wish. Channels answer the second: a channel is an MCP server that forwards events from non-Claude sources, such as a deploy pipeline's webhook, into the session. She opts one in with `--channels`, and events arrive only while the session is open.

Channels are a research preview needing claude.ai or Console API key authentication, unavailable on Amazon Bedrock, Google Cloud's Agent Platform, or Microsoft Foundry. On Team and Enterprise plans they stay blocked until enabled.